AWS credentials authenticate a shell request that edits a Claude Managed Agents agent on Amazon Bedrock. In curl, the access key ID and secret access key go in `--user`, the session token goes in the `x-amz-security-token` header, and `--aws-sigv4 "aws:amz:$AWS_REGION:bedrock"` produces the AWS SigV4 signature. Two Anthropic headers name the API version (`2026-10-21`) and the beta (`managed-agents-2026-04-01`). Together these parts form a call to the Update Agent endpoint:

```bash
curl https://bedrock.$AWS_REGION.amazonaws.com/anthropic/v1/agents/$AGENT_ID \
    --aws-sigv4 "aws:amz:$AWS_REGION:bedrock" \
    --user "$AWS_ACCESS_KEY_ID:$AWS_SECRET_ACCESS_KEY" \
    -H "x-amz-security-token: $AWS_SESSION_TOKEN" \
    -H 'anthropic-version: 2026-10-21' \
    -H 'anthropic-beta: managed-agents-2026-04-01' \
    -H 'Content-Type: application/json' \
    -d '{"system": "You are a general-purpose agent.", "version": 1}'
```